**Incremental caching of a chat with explicit breakpoints in the Claude Messages API**

A chat application resends its whole history with every request, and most of that history is identical to what it sent a moment ago. Prompt caching on the Claude Messages API lets the API resume from a stored prefix of the prompt, so the old turns are not processed again. An explicit cache breakpoint is a `cache_control` field placed on an individual content block.

For a conversation, the rule is to put `"cache_control": {"type": "ephemeral"}` on the final block of the final message, and to do so again on every turn. The marker therefore travels forward as the history grows, and each request extends the cache by the newest exchange.

Older markers are not carried along. A block that held `cache_control` on turn three is sent without it on turn four. Nothing is lost by this, because the system finds the longest sequence of blocks that it has already cached and uses that sequence automatically. A request arriving within 5 minutes reads those now unmarked blocks from the cache and renews their lifetime.

The system message keeps a breakpoint of its own on every request. Its purpose is recovery: when more than 5 minutes pass without use and the system message is evicted, the next request writes it back into the cache.

The `usage` object of each response shows whether the arrangement works. `cache_read_input_tokens` should match the conversation up to the previous turn, `cache_creation_input_tokens` should match the new assistant and user turns, and `input_tokens`, described as the tokens in the new user message, should be minimal.